A family liaison at an elementary school spent much of her week trying to reach parents who could not read the English newsletters sent home. ClassDojo, the education company that builds classroom tools with Claude, has this problem in view. According to Anthropic's ClassDojo case study, ClassDojo sees Claude helping break down language barriers in two ways: real-time translation and resources in families' native languages. The case study calls this a critical need because one in five US families don't speak English at home. The liaison noted that the point appears in the case study's discussion of the future of education, as something ClassDojo sees Claude helping with, and she cited the one-in-five figure to the case study when raising translation at a staff meeting.